**Claude Desktop asks you to log in after sitting idle**

A Claude for Government user who leaves Claude Desktop unused may come back to a request to sign in. The session has ended after a period of inactivity, and the length of that period is the agency's choice. Existing chats remain on the computer. Reconnecting takes a sign-in completed in the browser, which opens when the user selects Sign in again in the app.